Claude Code's Grep tool is built on ripgrep and uses ripgrep's regex syntax. Regex metacharacters in a pattern must be escaped when they are meant literally. Finding `interface{}` in Go code, for instance, takes this pattern:

```
interface\{\}
```

If ripgrep rejects a pattern, a glob, or a file type, Grep returns an error that includes ripgrep's diagnostic. Claude can read it, correct the input, and search again.